**Worked Example: Rehearsing a Domain's Lifecycle with the Porkbun Plugin**

A developer wants an AI assistant to look after a new domain through the Porkbun plugin from the Claude marketplace, which is Porkbun's official MCP (Model Context Protocol) server. Before paying for anything, she mints a sandbox key. Such a key is free and isolated, and it allows a rehearsal of the full domain lifecycle that spends no money and reaches no real registry.

**Looking things up.** The server's lookup and account tools suit the start of the rehearsal. For the name she has in mind, the relevant ones are `check_domain`, `get_registration_requirements` and `get_pricing`. For the account, there are `get_balance`, `get_api_settings`, `list_domains` and `get_domain`. The same group also contains `ping` and `list_marketplace`.

**Making changes.** Registration goes through `register_domain`. The tools for adjusting the domain afterward include `update_nameservers`, `update_contacts` and `update_auto_renew`. Later stages of the lifecycle correspond to `renew_domain` and `transfer_domain`.

**What else she could ask for.** Registering, renewing and transferring domains is one part of what the server allows. Through it, an assistant can also manage DNS and DNSSEC records, retrieve SSL bundles, and configure glue records and URL forwarding alongside the nameservers and domain contacts already mentioned.